**Paused turns in the Claude Messages API**

Server tools are tools such as web search that the Claude API runs on its own side. While Claude works with them, the API runs a server-side sampling loop, and that loop has an iteration limit, which defaults to 10 iterations for each request. When the loop reaches the limit, the Messages API returns a response whose `stop_reason` field is `pause_turn`. The turn is unfinished, and the application decides whether to let Claude carry on.

A paused turn differs from a client tool call. A client tool is one that your own code runs, and when Claude stops to call one, the stop reason is `tool_use`. It is never `pause_turn`. An agent loop that uses server tools therefore needs its own handling for `pause_turn`, separate from the code that executes client tools.

Continuing a paused turn takes a new request. It carries the earlier messages, followed by the paused response's `content`, unmodified, as an `assistant` message. That content can contain a `server_tool_use` block (the record of a server tool call) with no result block, and such a block stays in. The request defines the same `tools` as the one before it, and the `assistant` message comes last, with no user message after it.

Some responses also include a `container`, which the code execution tool uses. In that case the continuation request sends the container's ID back as well, so that the turn keeps its files.

These steps describe requests without Resumable Messages, a beta feature that lets one turn span several requests and continues a paused turn with a resumption token.